**What goes in the `options` list of Claude Code's `modelPicker` setting: aliases or full IDs?**

*I'm replacing the built-in `/model` rows and don't want to break anything along the way.*

It depends on the model. In the `options` field of the `modelPicker` managed setting, list each pinned model by its alias, such as `{ "model": "opus" }`. List any other model by your provider's model ID.

There is a third group to remember. Automatic model fallback is how Claude Code switches to another model, and to keep it working you add your provider's IDs for the fallback versions. For example, add versions 4.8, 5, and 5.5 if you haven't pinned Opus, and add versions 5 and 5.5 if you haven't pinned Sonnet.